Rafael supervises customer support at an internet provider. When he reads through what the company's voice assistant said to callers, he sometimes finds a problem that needs to be recorded and annotated, and he asks whether he can do that from Claude.

The ElevenLabs plugin for Claude, which connects Claude to an ElevenLabs workspace for building with ElevenAgents, lists four triage ticket tools on its Claude marketplace page:

```
agents_create_triage_ticket
agents_create_manual_triage_ticket
agents_add_triage_ticket_comment
agents_add_triage_ticket_turn_comment
```

Two are named for creating tickets, one of which carries "manual" in its name. The other two are named for adding comments: a ticket comment and a turn comment. The same plugin lets users review conversations and read transcripts, so Rafael's reading and the triage ticket tools sit in one chat. He signs in with ElevenLabs to get started.